`_count` is the FHIR search parameter for the number of results per page, according to the pagination reference in the `fhir-developer` skill of Anthropic's Claude for Healthcare plugin. The reference gives no single default for it: the value is server-defined, often 10-100. A request for patients named Smith, ten to a page, carries the parameter in its query string:

```
https://fhir.example.org/Patient?name=Smith&_count=10
```